**Claude Fable 5.1 in investigation and research work**

Anthropic's Claude Platform page presents Claude Fable 5.1 as suited to "Expert-level work for frontier research." Three customers quoted there describe the model at work on problems of diagnosis or discovery.

The first concerns root cause analysis, the work of identifying why a failure occurred. The customer behind an agent named Bits Investigation builds its evaluations from real production incidents and scores the agent's output against root causes that its own engineers identified. It called Fable 5.1 "a leading model" on these incident investigation evals. According to this customer, the model showed stronger reasoning than Opus 5 and successfully diagnosed the most complex production incidents tested.

A second account comes from clinical research. Fable 5.1 was asked to review a project for Rakuten Medical after three other frontier models had signed off on it. The customer said Fable 5.1 found a gap that none of the three had seen and insisted on testing it further. The model then proposed a completely new hypothesis, which turned a dataset the team had written off into a new research direction in one afternoon. The speaker described it as the first time a frontier model like Claude had empowered them to explore new research in this way.

The third customer runs a research suite, on which it said Fable 5.1 set new best scores. One task drew a novel solution along a completely different axis than the customer had previously seen from other models or from human researchers, and results rose well above the earlier plateau. That customer judged the model "better at creative problem solving and getting that flash of insight you need to solve a difficult problem."